**I want to try five cost changes on our Claude API pipeline and rerun the eval after each. Do I really need sign-off every single time? Seems heavy.**

You need approval for the spend, but there are two ways to get it. Every run that calls the model costs real API money, and that includes the baseline measurement as well as the validation pass after each change. Your plan is at least six paid runs. One option is to present the expected cost and get explicit approval before each run. The lighter option is to agree once on a measurement budget that covers all of them. While estimating, drop any change whose potential savings would not repay the runs and effort needed to validate it.